"The AI investment firm", Anthropic's guide, states a three-part outcome for using Claude in fund finance and treasury. The close takes less time. The team can run shadow calculations, its own figures checked against the fund administrator's, every period. Auditors can trace each figure to its source. The guide gives this outcome after use cases covering the month-end close, net asset value checks, fee recalculation, treasury, and regulatory filings.